# Which URL retrieves a vault credential? A guide by platform

The Claude API's beta Retrieve a Credential endpoint fetches one credential stored in a vault. The ending of the URL, `/v1/vaults/$VAULT_ID/credentials/$CREDENTIAL_ID`, is the same on three platforms, while the part before it changes. Anthropic's examples for all three send `anthropic-version: 2026-10-21` and `anthropic-beta: managed-agents-2026-04-01`.

**If you call the Claude API directly with an API key,** the host is `api.anthropic.com` and the key goes in a bearer header:

```bash
curl https://api.anthropic.com/v1/vaults/$VAULT_ID/credentials/$CREDENTIAL_ID \
    -H 'anthropic-version: 2026-10-21' \
    -H 'anthropic-beta: managed-agents-2026-04-01' \
    -H "Authorization: Bearer $ANTHROPIC_API_KEY"
```

**If you use Claude Platform on AWS,** the AWS region is part of the hostname:

```
https://aws-external-anthropic.$AWS_REGION.api.aws/v1/vaults/$VAULT_ID/credentials/$CREDENTIAL_ID
```

The request there is signed with SigV4 using AWS credentials, and it includes an `anthropic-workspace-id` header.

**If you use Google Cloud (Anthropic managed),** the host is `claude.googleapis.com`, and both the Google Cloud project and the workspace ID sit in the path ahead of an `/invoke` segment:

```
https://claude.googleapis.com/v1/projects/$ANTHROPIC_GOOGLE_CLOUD_PROJECT/locations/global/workspaces/$ANTHROPIC_GOOGLE_CLOUD_WORKSPACE_ID/invoke/v1/vaults/$VAULT_ID/credentials/$CREDENTIAL_ID
```

Authentication on Google Cloud also uses a bearer header, but the token comes from gcloud: `-H "Authorization: Bearer $(gcloud auth application-default print-access-token)"`.

The direct API and Google Cloud requests look alike in their `Authorization: Bearer` header, so check where the token comes from when you adapt a command. An Anthropic API key belongs with `api.anthropic.com`, and a gcloud access token belongs with `claude.googleapis.com`.